# VTT, SRT and TXT compared in the Zoom plugin's RTMS transcript example

One `@zoom/rtms` example in the partner-built Zoom plugin's RTMS skill writes three transcript files at the same time. It creates the directory `recordings/${streamId}` with `fs.mkdirSync(baseDir, { recursive: true })`. Every segment that reaches `client.onTranscriptData` is then appended to each file as a `userName: text` entry, where the speaker comes from `metadata.userName`. In the two timed formats, such an entry with a start and end time is called a cue.

| Property | `transcript.vtt` | `transcript.srt` | `transcript.txt` |
|---|---|---|---|
| File header | `WEBVTT\n\n` | None written | None written |
| Time form | HH:MM:SS.mmm | HH:MM:SS,mmm | ISO timestamp in brackets |
| Time basis | Relative to the first segment | Relative to the first segment | Absolute |
| Cue number | None | Starts at 1 and increments | None |
| Duration | Fixed 2 seconds | Fixed 2 seconds | None |

VTT and SRT share most of their logic. The SRT formatter takes the VTT timestamp and swaps the period for a comma, both formats put ` --> ` between start and end, and both end a cue 2,000 ms after it starts. The plain-text file ignores the relative clock and records the segment's own timestamp.

```javascript
function formatSrtTimestamp(ms) {
  return formatVttTimestamp(ms).replace('.', ',');
}

const relative = timestamp - startTimestamp;
const endTime = relative + 2000; // 2 second duration

const txtLine = `[${new Date(timestamp).toISOString()}] ${userName}: ${text}\n`;
```

Here `startTimestamp` is the timestamp of the first segment, and `formatVttTimestamp` turns milliseconds into HH:MM:SS.mmm. The first cue therefore reads `00:00:00.000 --> 00:00:02.000` in the VTT file and `00:00:00,000 --> 00:00:02,000` in the SRT file.